Claude Cowork was where a data scientist at Anthropic brought an idea for a new analytics dashboard, at a point when the team was still figuring out what it should show. By Anthropic's account, Claude Fable 5 could read the team's usage data during the conversation, so it knew which problems take weeks to get noticed. It ranked the metrics that would have caught those problems sooner. The data scientist left the conversation with a shortlist of metrics worth adding and a clickable prototype.